**Q: I figured that once we add a capable AI agent to our team, good collaboration would mostly sort itself out. Do the best teams really do anything special?**

They do. According to Claude Academy's course "Building Effective Human-Agent Teams," the best human-agent teams, where people and AI agents work together, rely on very intentional team practices and norms. Good results come from deliberate setup.

Four things mark those teams: clear roles, a written north star (the goal everyone is working toward), the right information access, and trust. Before you bring an agent into your team, check whether each of those four is in place, since the course treats them as what the strongest teams have in common.